**Getting objective metrics across many test cases**

A few manual trials show how a Claude API prompt handles only a narrow set of inputs. To learn how it performs over a wider range of test cases, and to get that information as objective metrics, a developer sends the prompt through an evaluation pipeline that scores it. Developing prompts in this more systematic way is called the evaluation-first approach.